**Worked example: a repotting checklist for two audiences**

Suppose a plant shop wants an Instagram carousel, a post of several slides, that lists the steps for repotting a houseplant. It posts in English and in Arabic. Four skills from Instagram Posts Skills - Automations.app, a plugin in the Claude marketplace on claude.com, match parts of this job. The order below is one plausible arrangement, and each description follows the plugin's listing.

1. **Design the checklist.** A checklist is one of four formats that `instagram-educational-post` designs, alongside tutorials, explainers and tip carousels. The skill aims at practical posts built from credible source material and clear examples.

2. **Adapt it for the second audience.** The shop turns to `instagram-brand-voice-localization`, which adjusts both the text and the graphics of a static post. It adapts them to a documented brand voice, audience language, regional context, reading direction and cultural nuances. Reading direction matters here because Arabic runs right to left.

3. **Review both versions.** With the slides drafted, `instagram-feed-accessibility` examines them. It reviews static images and carousels for visual accessibility, faithful alt text (the written description of an image), readable typography, contrast, caption support and mobile cropping.

4. **Validate the package.** Last comes `instagram-feed-approval-handoff`, which checks a posting package for a static image or carousel. Its validation includes the exact assets, captions, rights, accessibility, claim substantiation, account/format assumptions and human approval. A slide stating how often a plant needs a new pot is the kind of statement that claim substantiation concerns.